The `disable_parallel_tool_use` switch came to the Claude API on October 3, 2024. It turned off parallel tool use, in which Claude uses more than one tool. The switch goes inside the `tool_choice` field of a request, and a value of `true` ensured that Claude used at most one tool. This fragment shows only that placement:

```json
"tool_choice": { "disable_parallel_tool_use": true }
```

The wording "at most one" sets a ceiling of one tool.